Why would an agent offer to wrap up when half the work remains? A robotics team sees this while Claude Fable 5 ports their simulation suite: far into the session, it proposes summarizing and handing off to a new session. Their harness, the code that runs the agent loop, prints "tokens remaining" into every turn.

That countdown is the likely cause. In very long sessions, Claude Fable 5 can occasionally suggest a fresh session, offer a handoff summary, or trim its own work, and a visible remaining-token countdown is the most common trigger. The first remedy is to keep explicit context-budget counts out of the model's view where possible. If the harness has to show them, add a reassurance:

```text
You have ample context remaining. Do not stop, summarize, or suggest a new session on account of context limits. Continue the work.
```